Asking Claude a health-related question does not automatically open a Function member's entire health record. Only the data needed for that particular question is pulled, and the complete record is accessed only if it is relevant to the question. This minimal-data approach is how Claude works with the Function integration, the connector named "Function Health".